The session cookie of a home-repair quote site is set to `Strict`, and it isn't there when the browser returns from the Claude login. As a workaround, the developer finds the saved login values by searching for the `state` string in the returning URL.

That lookup is unsafe in Sign in with Claude (a Beta Service, subject to change). `state` is the random value that the back end creates when a sign-in starts. If the stored values are found by the callback's `state`, a forwarded link can sign the user in as someone else. The expected `state` has to be read from the session of the browser that delivered the callback.

The fix is the cookie. The one that ties the stored values to the browser needs `SameSite=Lax` so that it arrives on the redirect from `auth.claude.com`. It can be a separate cookie, and the main session cookie can remain `Strict`.